A technical writer illustrating a handbook wants to show what an AI system actually receives when someone sends it code. She assumed it reads characters as a person does. For a Claude Code request, Lydia Hallie's article of July 7, 2026 says the model never sees plain text. The first thing that happens on the server is tokenization: the text is split into pieces, and each piece is mapped to an integer from a fixed vocabulary the model was trained with. In the article's illustrative example, `const` might map to 1978 and `await` might map to 4293; these IDs are only illustrations. From that point on, the prompt is an array of integers, and that array is what the writer's handbook should show going into the model.